A default cap of 1,000 items per request applies to bulk operations in the official MCP server from ipgeolocation.io. Among that server's 16 tools, the ones whose names begin with "bulk" are `bulk_parse_user_agent`, `bulk_security_check` and `bulk_lookup_ip`. The server is offered in the Claude marketplace on claude.com under the name IPGeolocation.io MCP Server.